Scientists who are tired of re-explaining their research to Claude, who want a weekly report on new papers in their field, or who want to know whether a new model handles their work better can build a tool for each need. The tools are a workspace that holds their research context, a paper-finding agent and a benchmark of five tasks. All three are built during Claude Academy's AI Fluency for Scientists (beta).